Starting over with AI at the center, "as the reasoning engine, not an add-on," is the approach one security executive argues for, on the grounds that intelligence cannot be bolted onto "a fundamentally static architecture." The view appears in Anthropic's case study of the cybersecurity startup Artemis, and it belongs to Dan Shiebler, who co-founded Artemis and serves as its CTO.